A freelance marketer installs the QuickDesign CLI on a new laptop, tries to list his ad accounts, and gets this message back:

```
No valid Meta access token found
```

He searches the command list for a way to sign in to Facebook from the terminal and finds nothing, because no such command exists. Every `quickdesign meta` subcommand needs the user's Meta (Facebook) account connected to QuickDesign, and that connection is an OAuth authorization done in the QuickDesign web app. The CLI has no flow for it.

The fix has three steps. He opens app.quickdesign.io/deploy-meta, completes the "Connect Meta" step there, and runs the failed command again:

```bash
quickdesign meta accounts --human
```

The QuickDesign skill for Claude Code gives Claude the same instruction when this error appears: tell the user to complete "Connect Meta" in the app, then retry.